**My guess is that AWS lags on the newest releases, so Opus 5.6 and Sonnet 5.6 probably can't use Managed Agents async tools there. True?**

No. Claude Opus 5.6 and Claude Sonnet 5.6 are both listed for async tools in Claude Managed Agents on Claude Platform on AWS. The gap between platforms follows a model family and has nothing to do with how high the version number is.

Claude Mythos 5.2, Claude Mythos 5.1, and Claude Mythos 5 are listed for the Claude API and for Claude Models on Google Cloud (Anthropic managed), but not for Claude Platform on AWS. That is the only difference between the lists. The Fable, Opus, Sonnet, and Haiku entries match on all three platforms, and the feature is in beta on each.